**A pinned proxy is ignored because of its address**

When Claude Desktop on 3P (1.44121.1 or later) keeps following the OS proxy settings despite a pinned proxy, check how the address is written. An address that includes a user name and password, or that begins with anything other than `http://` or `https://`, causes the app to disregard `egressProxyUrl`. SOCKS URLs and the `user:password@` form are unacceptable for the PAC script key too, which is `egressProxyPacUrl`.